Microsoft Foundry is one of the cloud platforms on which a Java application can use Claude through the Anthropic Java SDK. A Gradle build gains that support from `com.anthropic:anthropic-java-foundry`, declared alongside the base SDK at the same version. The artifact supplies one thing the application must create, either with `builder()` or with `fromEnv()`: an instance of `FoundryBackend`.

```kotlin
implementation("com.anthropic:anthropic-java:3.27.0")
implementation("com.anthropic:anthropic-java-foundry:3.27.0")
```